**"Here's the output from last time," a user writes**

A user drops an old log into the chat while a test run hasn't finished. Claude sometimes takes text like this for the pending run's outcome, even when the application delivers every real result in a `tool_result` block. Relayed messages can be misread the same way. A deploy that depends on those tests therefore needs a guard in application code, independent of how Claude interpreted the log. The pending run here is an async tool call on the Claude Messages API, one answered earlier with `status: "running"`.